**`_template/README.md` and launch demo entries**

`_template/README.md` is the template that every entry in the `launch-demos/` directory of anthropics/claude-code-playground follows. That directory, part of a GitHub repository maintained by the Anthropic DevRel team, contains demos shown at model launches with the exact prompt and setup. Besides following the template, each entry links to a transcript where one can be shared, so the transcript link is conditional and not promised for every demo.